A special education co-teacher moves among groups during a science period and needs to see at a glance what each group should be doing at any point. Rule R1 in the science reference of Anthropic's `k12-lesson-differentiation` skill describes a teacher plan laid out in a way she can follow.

The plan is a single document, organized by lesson phase, that a teacher can use instead of the original lesson or alongside it. How a phase is written depends on how students work in it. Phases where all students work together are written once: Launch Phenomenon, Sensemaking Discussion and Synthesis. Phases where students work independently show all three tiers (Below, At and Above) in stacked labeled blocks. These are the Investigation and the explanation/CER task, in which students state a claim, give evidence and say why the evidence supports it.